A Zoom App running in a meeting with breakout rooms needs to handle room transitions, and it may also choose to sync its state between rooms. The reason is that every breakout room receives a meeting UUID of its own instead of sharing the main meeting's. This account comes from the "Breakout Room Integration" guide in the zoom-apps-sdk skill of the partner-built Zoom plugin for Claude.